Model Context Protocol (MCP) is a communication layer that supplies Claude with context and tools. A developer who adopts it does not have to write large amounts of tedious integration code for each outside service that Claude should reach. The application connects to MCP servers, which already contain the tools, prompts and resources for a service such as GitHub.